**I'd like to read what /ship's review found before Claude starts pushing fixes or answering my reviewers. How do I make Claude Code wait for me?**

Ask Claude in a message, and send it while the review is still running. Wording like this covers both the review findings and reviewers' comments:

```text
From now on, don't push code changes or reply to reviewers without asking me first. Show me the review findings and wait.
```

The timing matters because `/ship`'s review is followed by a watch, in which Claude can act on findings, push commits, and reply to reviewers without asking in auto mode. Keep in mind that the message is a request to Claude. Claude Code doesn't enforce it.